**Just confirming: every question in an mcp-builder evaluation needs exactly one right answer, correct?**

Correct. The evaluation guide in the mcp-builder skill (anthropics/skills repository) states that answers must be clear and unambiguous, and that questions must be designed so there is a single, clear answer. There is a second condition attached: the answer should be one that can be derived by using the MCP server's tools. This holds even though the same guide encourages including some ambiguous questions that force hard choices about which tools to call. The ambiguity belongs in how the question is approached, while the final answer must still be one verifiable value.